The waterfall panel of a claude-tag-oncall time chart zoom, which draws one row per step inside a time range, gives each retry attempt its own row so that a retry loop reads as a staircase. This holds up to about 20 attempts. Past that point, the run is collapsed into a single row labelled "N attempts × T s".